To manage inboxes through the Zoom Contact Center API, an app matches each operation to an OAuth scope. According to the granular scopes reference shipped with the Zoom plugin for Claude, the matches are:

- Listing inboxes takes `contact_center:read:list_inboxes:admin`.
- Fetching one inbox, or its email notification list, takes `contact_center:read:inbox:admin`.
- Creating an inbox takes `contact_center:write:inbox:admin`.
- Changing an inbox or its email notification takes `contact_center:update:inbox:admin`.
- Deleting inboxes takes `contact_center:delete:inbox:admin`.